**Receiving a multi-file Artifact version as a ZIP archive**

An Artifact version made of more than one file can be downloaded from the Claude Compliance API as a single ZIP archive. Two conditions hold: the version must have more than one file, and it must not belong to a Claude Doc (`artifact_type` of `claude_docs`) or a Claude Sheet (`artifact_type` of `claude_sheets`). The archive comes from the Download Code Artifact Version Content endpoint,

```
GET /v1/compliance/apps/code/artifacts/{artifact_id}/versions/{version_id}
```

when it is called with `multi_file_format=zip`.